# How to wire up a telemetry destination with the Anthropic Python SDK

An organization's telemetry destinations live under `client.organization.telemetry_destinations` in the Anthropic Python SDK. Here `client` is an SDK client, and `**params` stands for a request's keyword parameters.

**1. Create the destination.** `create(**params)` sends POST /v1/organizations/telemetry_destinations and hands back a `TelemetryDestination`.

**2. Test it.** `test(destination_id)` sends POST /v1/organizations/telemetry_destinations/{destination_id}/test. Its result is a `TelemetryDestinationTestResponse`, not a `TelemetryDestination`.

**3. Attach workspaces.** The nested resource `telemetry_destinations.workspaces` handles the workspaces of one destination. `add(workspace_id, *, destination_id)` posts to /v1/organizations/telemetry_destinations/{destination_id}/workspaces/{workspace_id} and returns a `TelemetryDestinationWorkspace`. The bare `*` makes `destination_id` keyword-only.

```python
def test_and_attach(client, destination_id, workspace_id):
    destinations = client.organization.telemetry_destinations
    result = destinations.test(destination_id)
    destinations.workspaces.add(workspace_id, destination_id=destination_id)
    return result, destinations.workspaces.list(destination_id)
```

**4. Check the result.** `workspaces.list(destination_id, **params)` takes the destination ID as its first argument, calls GET on .../{destination_id}/workspaces and returns `SyncPageCursor[TelemetryDestinationWorkspace]`.

**5. Maintain it.** `retrieve(destination_id)` (GET) and `update(destination_id, **params)` (POST) share the path /v1/organizations/telemetry_destinations/{destination_id}, and both give a `TelemetryDestination`. To see all destinations, call `list(**params)`, a GET on /v1/organizations/telemetry_destinations that returns `SyncPageCursor[TelemetryDestination]`.

**6. Undo.** Detach a single workspace with `workspaces.remove(workspace_id, *, destination_id)`, a DELETE on the path that `add` uses, which returns `DeletedTelemetryDestinationWorkspace`. The destination ID again goes in by keyword. Dropping the destination itself takes `delete(destination_id)`, a DELETE on the destination's path that returns `DeletedTelemetryDestination`.